# The Save simulator memory toggle

**Save simulator memory** is a toggle in the Claude desktop app, under **Settings > Code** or **Settings > Claude Code**, whichever you see. Turning it off turns on every iOS service in all simulators. It relates to Claude Code Desktop's ability to switch off unused services, such as iCloud and push notifications, when booting an iPhone or iPad simulator, which requires Claude Desktop v19.28495.0 or later. The iOS Simulator pane is in public beta on macOS.